**Q: What does `--force` do on `/reload-plugins` in Claude Code? Are the dashes required?**

It applies the reload even when the reload would invalidate the prompt cache. `/reload-plugins` brings pending plugin changes into the running session, but Claude Code holds it back when adding or removing a plugin MCP server or the `LSP` tool would invalidate the cache. The flag overrides that hold. The cost is that your next message re-reads the whole conversation instead of using the cache.

The dashes are optional, so these two lines do the same thing:

```text
/reload-plugins --force
/reload-plugins force
```